A project pinned to one release of the Anthropic Java SDK can still use values that the release has no constant for, such as a newer beta header or a newer Claude model. Enum-like classes in this SDK are open and accept arbitrary strings, which a closed Java `enum` would not. Pass the string to the class's factory method, `of(String)`, as with these placeholder names:

```java
import com.anthropic.models.beta.AnthropicBeta;
import com.anthropic.models.messages.Model;

AnthropicBeta beta = AnthropicBeta.of("some-new-beta-2026-01-01");
Model model = Model.of("some-new-model");
```